JEP 512 defines the compact source files of JDK 25, the form in which Anthropic writes its Java SDK samples. In that form the entry point is a bare `void main()` and output goes through `IO.println()`. An earlier JDK needs a class, a conventional main method and `System.out.println(...)`:

```java
// JDK 25 compact source file
void main() {
    IO.println("Hello, Claude");
}
```

```java
// Earlier JDK
public class Main {
    public static void main(String[] args) {
        System.out.println("Hello, Claude");
    }
}
```

The SDK itself supports Java 8 and later, and its Claude API calls stay unchanged.